To log only the instruction files that Claude Code loads lazily, partway through a session, filter the hook with `"matcher": "path_glob_match|nested_traversal"`. To catch the files loaded when the session begins, use `"matcher": "session_start"` instead. Both filters name reasons for a load, because the matcher of an `InstructionsLoaded` hook (the event for `CLAUDE.md` and `.claude/rules/*.md` loads) runs against the `load_reason` field.